**We've heard Enterprise Frontier Safeguards lets you avoid the 30-day retention on models like Claude Fable 5.2. Could our clinic's patient-records workload go that way too?**

The first part is right for organizations that qualify. Covered Models, the Claude models such as Claude Fable 5.2 and Claude Opus 5.6 that otherwise require 30-day retention, can be used under EFS ZDR once you set up Enterprise Frontier Safeguards (EFS). EFS ZDR is a zero data retention arrangement and is in beta. Your patient-records workload can't use it, though. Don't send protected health information (PHI) to a workspace that uses EFS, because EFS is not a HIPAA-eligible service and isn't covered under your Business Associate Agreement.